**Our security engineers are in the Cyber Verification Program. What happens to their requests if we apply through our vendor's link?**

The answer differs for the two things that the application can grant. Enterprise Frontier Safeguards (EFS, in beta) can be combined with the Cyber Verification Program, so that pairing is allowed. The data retention exemption, which lets Covered Models (those that require data retention) run under the vendor's Legacy zero data retention, doesn't cover Cyber Verification Program requests.

Don't assume that other Anthropic access programs work the same way, because some of them can't be combined with EFS. Give your Anthropic account team or Anthropic support the list of programs that your organizations use.